**We store session IDs without the prefix. Is that fine for listing files?**

*Our database strips the leading `sesn_` from Claude Managed Agents session IDs to keep keys short. Can I pass the remainder as `scope_id`?*

No. The API validates the prefix, so `scope_id` (the Files API list filter that selects one session's files) must be the ID that `sessions.create()` returned, unchanged, such as `sesn_011CZx...`. Store the whole string. In TypeScript, the simplest approach is to pass it directly from the session object:

```ts
client.beta.files.list({
  scope_id: session.id,
  betas: ["managed-agents-2026-04-01"],
})
```

The same verbatim value belongs in the REST query `?scope_id=<session_id>` and in the `ant` CLI's `--scope-id` flag.